**A mod still runs old code after a broken edit**

A Claude Code mod can go on working with its last good version after an edit fails to load. Be careful with a full plugin reload in that state: if the edit is still broken when all plugins reload, for example through `/reload-plugins`, Claude Code unloads the working version too. The line that signals this state, with the cause at its end, is:

```
reload failed, the previous version stays loaded: <reason>
```